**Q: My code grabs the first tool call from Claude's response and ignores the rest of the content. Claude only asks for one tool per turn unless I switch something on, right?**

That assumption will drop calls. Parallel tool use, meaning Claude requesting several tools in a single response, is the default behavior of the Claude API, with nothing to switch on. When Claude decides to use tools, the response's `stop_reason` is `tool_use`, and that one assistant turn may hold several `tool_use` blocks, each a separate request to run a tool. Loop over all of the content. In Python:

```python
tool_uses = [block for block in response.content if block.type == "tool_use"]
```

Every block in that list needs its own `tool_result` block in your next user message.